`stream.text_stream` in the Anthropic Python SDK reads every event of a streamed Claude Messages API reply and passes only the text to the calling code. That text travels in `content_block_delta` events, and the text of one such event can stop partway through a word. In the example, `client` is `anthropic.Anthropic()`, and `...` stands for the `model`, `max_tokens` and `messages` arguments.

```python
with client.messages.stream(...) as stream:
    for text in stream.text_stream:
        print(text, end="", flush=True)
```